A technically minded paralegal has no Google Drive or Sheets connector, yet she wants the review spreadsheet created for her directly instead of importing files by hand. She asks what has to be in place on her machine.

For the tabular-review skill in the corporate-legal plugin of Anthropic's claude-for-legal repository, the second-choice route is the Google Sheets API via ADC, meaning application-default credentials. It has two prerequisites. She must have set up this login:

```
gcloud auth application-default login --enable-gdrive-access
```

The Python package `google-api-python-client` must also be available. With both in place, the skill's Google Sheets spec has Claude create the spreadsheet with `sheets.spreadsheets().create()` and apply formatting with `batchUpdate`. A `gdrive` or `gsheets` MCP with write/create capability would be preferred if one were connected, and CSV with manual import remains the fallback when the prerequisites are missing.